A tide-chart assistant for sailors ships with a container image that loads the app's secrets at startup. The organization's admin reuses that container to point trace export at a new monitoring vendor, supplying his own token, and the change is rejected.

The loaded secrets include `ANTHROPIC_API_KEY`, and that variable is the thing to check. On the Claude API, when it is set, the SDK and the CLI send that key instead of the admin's sign-in or token. A request to add, change, or delete an OpenTelemetry destination (the setting that holds an OTLP endpoint and how to authenticate with it) can then fail.

He clears the variable in the container's shell and repeats the request:

```bash
unset ANTHROPIC_API_KEY
```

Adding and changing destinations also requires the admin role in the Claude Console organization. The developer role can view them.